Two conditions together make a trial participant lost to follow-up: the person no longer reports for scheduled study visits, and the person cannot be reached to finish all procedures the protocol requires. This definition appears in Section 7.3 of `FDA-Clinical-Protocol-Template.md`, the suggested protocol format for NIH-funded Phase 2 and 3 trials under an Investigational New Drug (IND) or Investigational Device Exemption (IDE) application. The file ships as an asset of the clinical-trial-protocol skill in Anthropic's anthropics/healthcare repository on GitHub.